**Several people here administer Claude Tag. When it's my turn to replace a service's secret, what sequence keeps me out of trouble?**

Follow three steps with the Claude Tag API, which is in beta for Claude Enterprise organizations only:

1. Read the Bundle credential and check its hosts and settings, including any token endpoint. They will apply to your new secret, and someone else might have changed them since you last looked.
2. Send the update with the new secret. Claude Tag starts using it within about a minute, and an API update leaves the credential's ID unchanged.
3. Wait a few minutes, then revoke the old secret at the outside service.

Reading needs the `read:claude_tag` scope on your Enterprise Admin API key, and updating needs `write:claude_tag`.